If an admin has restricted who can use Claude in Slack, you may need to connect your Claude account and resend your group DM message. Claude Tag tells you so with a notice visible to you alone: "This workspace only lets people with a connected Claude account work with me." A different admin action, turning Claude off for the whole workspace, produces the reply "Claude is disabled in this channel."